**Q: A colleague at another company described an "Inventory tab" for Claude plugins. My Organization settings has nothing by that name. Am I in the wrong place?**

Probably not. Claude Team and Enterprise organizations see plugin settings in one of three layouts, and you can tell which by what **Organization settings** lists:

* **A Plugins & skills page**, with tabs such as **Inventory**, **Marketplaces**, **Requests** and **Policy**.
* **A Library group**, with separate pages such as **Plugins**, **Marketplaces**, **Requests** and **Policy**. Here the **Plugins** page lists what the **Inventory** tab lists.
* **A Skills page beside Plugins and Marketplaces pages**. This is an earlier layout, and its pages and controls can differ from those of the other two.

With a **Library** group, open **Plugins** to see what your colleague sees.